Claude in Chrome carries out an inbox cleanup inside the user's own Gmail session. For that reason, the user must already be logged into their Gmail account before starting the Claude in Chrome session. Working through that session, Claude can read the content of emails, see information about who sent them, and check whether a message has been opened. These abilities let it sort the inbox against criteria such as sender type or unopened newsletters.